Claude Cowork has been enabled across all Claude Enterprise licenses at Jamf since early 2026, according to Anthropic's case study of the company. At Jamf, which manages and secures Apple devices for more than 70,000 customers worldwide, Cowork gives non-technical employees a way to build interactive, reusable tools without engineering involvement.